**Q: I'm sorting Anthropic's customer stories by industry and partner. Coinbase goes under financial services with Google as the partner, right?**

Yes, both are correct. Anthropic's Coinbase case study gives the industry as financial services and names Google as the partner. The remaining profile fields list Coinbase's company size as medium, its location as North America, and the product it uses as the Claude Platform. The case study is titled "Coinbase enhances customer support and operational efficiency with Claude," and it covers the cryptocurrency exchange's customer support chatbot, agent assist tool and help center search.